**How to let a non-Owner attest on the Security posture page in claude.ai**

A custom role lets a member attest on the Security posture page while staying out of the Owner role. The steps below work only if Security posture is available to your organization, since a role gives no access otherwise.

1. In claude.ai, go to **Organization settings** and open the **Roles settings** page at https://claude.ai/admin-settings/roles. Custom roles are set up here and assigned to groups here.
2. Open the custom role's **Admin permissions** tab and look for a row named **Security posture**. Organizations on a HIPAA-ready Enterprise plan do not have this row.
3. Choose **Can manage** in that row. It lets the member see the page, attest, and clear attestations, without the ability to turn the page off and on. The row's other setting, **Can view**, would let the member look at the page but not attest.
4. Assign the custom role to the member's group.
5. Check the member's role type on the Members page. It must be **Custom**. With another type, such as **User** or **Admin**, the custom role gives that member no access to the page.

**Owner access** is a separate row on the same **Admin permissions** tab. A custom role with it also permits attesting, and it adds the power to turn the page off and on, so **Can manage** is the narrower grant.

When the **Security posture** row is missing in step 2, neither **Can view** nor **Can manage** can be chosen. The page is then reachable only by an **Owner**, a **Primary owner**, or a member whose custom role has **Owner access**.